Apart from the campaign and audience tools, what else does Vibe.co expose to Claude? I'm mostly curious about handling video creatives.

Creatives get four tools in the Vibe.co connection: `prepare_creative_upload`, `upload_creative`, `list_creatives` and `get_creative_details`. Uploading video creatives is one of the capabilities that Vibe.co names on its Claude marketplace listing. Six more tools cover other work on the streaming TV platform: `query_metrics`, `get_activity_log`, `get_business_rules`, `list_tv_inventory`, `search_locations` and `search_help_center`. The last three line up with capabilities that Vibe.co describes as browsing TV inventory, searching locations and getting answers from the Vibe help center.